An engineering lead has three security chores this week: check an entire legacy service, review a contractor's pull request, and get fixes drafted for problems already reported. He wants to know whether one tool covers all of them.

Running `/claude-security` in Claude Code opens the menu of the Claude Security plugin, which offers three jobs.

**Scan codebase** covers the whole repository or a scoped part of it, so it fits the legacy service.

**Scan changes** covers the current branch's diff, a pull request's diff, or one commit. For the contractor's pull request, its branch has to be checked out.

**Suggest patches** takes a report's findings and turns them into patch files, which he reviews and applies when he chooses.